Claude Cowork became generally available on all paid plans on April 9, 2026, according to Anthropic's announcement of that date. Claude Code on Desktop reached general availability the same day, also on all paid plans. Both run on macOS and Windows and are reached through the Claude desktop app, which is downloaded at claude.com/download. Anthropic described Cowork as something teams within companies use for handling tasks, drafting project deliverables and keeping teams up to date.